An operator who has returned self-hosted Claude Managed Agents to a 0.17.x release may want to free storage by deleting idle sessions' `/workspace` files automatically again. That has to wait for the next upgrade. On 0.17.x and all older releases, automatic deletion can remove files that are still needed, so the mechanism behind it, idle cleanup, is left off. The relevant setting remains `0`: `dispatcher.retentionDays` on Kubernetes, `CMA_SANDBOX_WORKSPACE_KEEP` on Docker Compose.